A Ruby request to an older Claude model (one without adaptive thinking) with `max_tokens: 4000` can't give thinking a budget of 4000, because the budget must be smaller than `max_tokens`. A budget of 500 is out as well, being under the minimum of 1024. A value such as 2000 fits, and it goes in `budget_tokens` alongside `type: "enabled"`:

```ruby
max_tokens: 4000,
thinking: { type: "enabled", budget_tokens: 2000 }
```